Two options can be on the table when an agent's MCP server needs a vault credential: a static token that lives a long time, or OAuth with a refresh token. For configurations using the beta Anthropic Terraform provider, the second is preferred wherever the service offers OAuth support. The credential kind to reach for in that case is `mcp_oauth`.